Does an application need to strip out earlier reasoning before routing a conversation to a different Claude model or platform? It does not. Anything of this kind that the new model is unable to read is dropped by the API at no charge, though that dropped reasoning is not carried over. The application's job is to pass the thinking blocks along exactly as they were received, with no edits.